A technical writer has Claude Code save rough notes to temporary files while drafting. When she types `/clear` to begin a new topic, she wants those notes deleted. When she simply quits for the day, she wants them left alone.

A `SessionEnd` hook in Claude Code can tell the two cases apart. Hooks are shell commands run automatically at lifecycle events, and the `matcher` field on `SessionEnd` filters on the reason the session ended. The `clear` reason is set when you run `/clear`, so this entry in her settings file fires then and not on normal exits:

```json
{
  "hooks": {
    "SessionEnd": [
      {
        "matcher": "clear",
        "hooks": [
          {
            "type": "command",
            "command": "rm -f /tmp/claude-scratch-*.txt"
          }
        ]
      }
    ]
  }
}
```

The `rm -f` command removes the files matching `/tmp/claude-scratch-*.txt`.